v2.1.336 is the earliest Claude Code version on which Team and Enterprise users can get computer use in the CLI, the public beta that lets Claude click, type and see the screen on macOS. An older installation is one reason that `/mcp` leaves out the `computer-use` server, and updating Claude Code removes that obstacle. To compare the installed version against this minimum, run `claude --version`.